A nightly job that Tomás maintains runs Claude Code with `claude -p` and `--output-format stream-json`, the format that prints one JSON event per line. His script grabs the last line and treats it as the final answer, and a colleague has warned him that this assumption is fragile.

Position in the stream doesn't identify the outcome. A message such as a task notification can come after a `result` message and start another turn, so a stream can hold more than one result. The reliable method is to find each `result` message by its `type` field:

```bash
claude -p "Summarize this project" --output-format stream-json --verbose --include-partial-messages | \
  jq 'select(.type == "result")'
```

A successful `result` message contains any final response text, the running cost total, and session metadata. Tomás's script should handle every message that matches, not just one line.